**Q: I'm pretty new to the terminal. I installed Claude Code on my Mac with the `curl ... install.sh` command. How do I get rid of it?**

That command is the native installer. To uninstall a native installation of Claude Code on macOS, Linux, or WSL, delete the binary and the version files:

```bash
rm -f ~/.local/bin/claude
rm -rf ~/.local/share/claude
```

The installer also added an entry to your `PATH`, the list of folders your shell searches for commands. To remove it, open your shell startup files, such as `~/.zshrc`, and look for the comment `# Added by Claude Code's installer`. In each file that contains it, delete the comment and the `PATH` line under it.

If `claude` still runs afterward, you likely have a second installation or a leftover shell alias.